An operations engineer runs a long-lived service on Linux that starts Anthropic Sandbox Runtime (srt) once and then wraps many commands over the day. Hours in, someone creates a folder that one of his filesystem entries spells, and he asks whether the part of srt that watches for sandbox violations will take it into account.

It will not. On Linux, srt's violation monitor takes its lists at `initialize()`. A folder created after that point counts for the commands wrapped after it, because srt looks at what exists when each command is wrapped. The monitor, however, does not learn of the folder. For his service, the rules applied to later commands reflect the new folder, while the monitor keeps working from the lists it took at `initialize()`.